**Q: I already set `betas` on the Anthropic Terraform provider. As I understand it, setting `betas` on an `anthropic_beta_skill` data source replaces that list. Is that correct?**

No, it adds to the list. The `betas` argument of the `anthropic_beta_skill` data source is an optional list of strings, and its values are sent in the `anthropic-beta` header in addition to the `betas` set on the provider. The provider-level values are therefore still sent, and the data source only needs to carry the extra ones. Because the argument is optional, it can be left out when the provider's own `betas` are enough.

```hcl
data "anthropic_beta_skill" "example" {
  skill_id = var.skill_id
  betas    = var.extra_betas
}
```